Scripts that call Claude Code with `-p` can run without hooks, LSP, plugin sync, skill directory walks or auto-memory. The condition is authentication: because keychain and OAuth auth are switched off in this mode, the script must provide `ANTHROPIC_API_KEY` or pass an `apiKeyHelper` via `--settings`. The mode arrived in 2.1.81 and became roughly 14% faster to the API request in 2.1.83. The flag that selects it is `--bare`, paired with `-p`:

```
--bare -p
```